**Auto mode and connector tool permissions in Claude Cowork**

Auto mode ("Automatically approve") in Claude Cowork treats each connector tool according to its permission setting:

- "Needs approval": runs without asking, unless an automated check flags the action as risky.
- "Always ask": asks for permission.
- "Blocked": denied.
- "Always allow": runs without asking and without the automated check.

The last rule has an exception. A tool that its connector marks as destructive, such as one that deletes data, is still checked, or Claude asks the user first.